**Hand-written checks at the top of every function**

A wildlife researcher, Anneke, wrote a small Model Context Protocol (MCP) server for planning field trips. Each tool begins with `if` statements that reject a latitude of 400 or a full state name such as "California". She would rather declare the rules once, next to each argument.

In the Python MCP SDK (2.4.0 or higher, Python 3.11 or higher), she wraps each parameter's type in `Annotated` and adds a Pydantic `Field`. The `description` explains the parameter. `min_length` and `max_length` limit a string's length, and `ge` and `le` set the lowest and highest allowed numbers. These constraints become part of the tool's input schema, and the SDK rejects a call that breaks them before her code runs. These parameter declarations come from the MCP weather server tutorial's two tools:

```python
from typing import Annotated
from pydantic import Field

# in get_alerts
state: Annotated[str, Field(min_length=2, max_length=2, description="Two-letter US state code (e.g. CA, NY)")]

# in get_forecast
latitude: Annotated[float, Field(ge=-90, le=90, description="Latitude of the location")]
```